A railway-simulation hobby site wants a 250,000-token route encyclopedia generated in one response. Its developer uses Claude Fable 5.1 and has heard that queued jobs can write longer answers.

That is true only for certain models. Claude Fable 5.1's max output of 128K tokens is the synchronous Messages API limit. The Message Batches API allows up to 300k output tokens with a beta header:

```
output-300k-2026-03-24
```

The supported models are Claude Opus 4.6, Opus 4.7, Opus 4.8, Opus 5, Opus 5.5, Sonnet 4.6, Sonnet 5, Sonnet 5.5 and Haiku 5.5. Claude Fable 5.1 is not among them, and neither are Fable 5.2, Opus 5.6 or Sonnet 5.6.

A single response of that length means a batch request with the header on a listed model, such as Claude Opus 5.5. On Claude Fable 5.1, the encyclopedia has to be split into parts within 128K.